Claude Tag has notes that Claude shares across a workspace, so it is fair to ask whether something you tell Claude privately ends up in them. It does not, provided you said it in a direct message (DM). Claude keeps that knowledge inside the DM where it was learned, and you are the only person to whom the DM's memory is available.